**Q: Where can I set how many tool calls run at once in self-hosted Claude Managed Agents? Only on the full worker?**

Two SDK helpers accept the option. `EnvironmentWorker`, which handles polling, setup and tool runs, takes `max_concurrent_calls`, and so does the session tool runner, `client.beta.sessions.events.tool_runner()`, which runs tools for a single session. TypeScript names the option `maxConcurrentCalls` and Go names it `MaxConcurrentCalls`.

The default is 1. A higher value lets calls from different session threads run concurrently, so your tools must be safe to call concurrently. One thread's calls still run one at a time, except in a session with async tools. To remove the limit, use `None` in Python, `null` in TypeScript or `-1` in Go. Managed Agents is in beta (`managed-agents-2026-04-01`).